Saturation of a workload occurs when models solve nearly all that it asks, and it can let a lower Claude tier match a higher one for much less money. On one coding subset in Anthropic's runs, Claude Fable 5.1 and the model one tier below it both largely saturated the tasks. The lower model, at its default effort, matched Claude Fable 5.1 for a fraction of the cost. Pricing both candidates per completed task on your own Claude API traffic shows whether the same holds there.